# Glossary: terms used in Claude's IP allowlist

IP allowlisting is a beta feature of Claude Platform and Claude Enterprise organizations. It denies covered requests whose public IP address falls outside a list that the organization maintains. Settings and behavior can change during the beta.

**Entry.** One item on the list. It can be IPv4 or IPv6, and it can name one address or a block of them. An organization's list has room for up to 1,000 entries.

**Single address.** An entry that matches exactly one IP, such as `203.0.113.5`.

**CIDR range.** An entry written as an address and a prefix length, such as `203.0.113.0/24` or `2001:db8::/32`. A smaller number after the slash means a wider block. The widest blocks accepted are `/8` in IPv4 and `/32` in IPv6.

**Public address.** The address that your traffic has when it leaves your network. The list takes public addresses only, because the public address is what Anthropic compares on each request.

**Private range.** A block used inside a network, such as `10.0.0.0/8`. It should not be listed, even though its prefix length is within the IPv4 limit.

**Shared proxy address.** An outbound address that others can also send traffic through. Proxies that carry your traffic belong on the list. With a shared one listed, though, an attacker holding a leaked key or a stolen sign-in could potentially use that credential through the proxy.

**Activity Feed.** The part of the Compliance API that records changes to the allowlist so that they can be audited. It does this for organizations that have set up the Compliance API. The record is useful when admins or owners may open the allowlist settings from any IP address, since someone who compromises such a session could edit the list remotely.